**Which field controls write vs. read-only repos on a Claude Tag Bundle? We have services in Go and Java.**

A Bundle keeps two separate repository lists. The write access list is `repositories`, and the read-only list is `read_only_repositories`. Some SDK languages spell them differently. In Go and C#, they are `Repositories` and `ReadOnlyRepositories`. In Java and PHP, the read-only list is `readOnlyRepositories`, while the write access list keeps the name `repositories`. Note that the plainly named `repositories` field is the one that grants write access, so a repository meant only for reading belongs in the other list. The Claude Tag API is a beta for Claude Enterprise organizations.